Customers, auditors and quality managers receive the outputs of Anthropic's Claude for Manufacturing plugin, and an invented zero in those outputs gets acted on. That makes it worse than silence, whereas a gap that is named is useful. On this reasoning, the plugin's skills are told to state that a thing cannot be determined, when that is genuinely so, and then go no further. The rule is written in the plugin's shared file `absent-is-not-zero.md`.